**Q: People keep having Claude build HTML dashboards when a plain table would do. I assume my only option on Claude Enterprise is to take the capability away?**

You don't have to remove it. Use organization instructions, the standing guidance that admins inject into every Claude conversation in the org, and tell Claude to confirm with the user before producing that token-intensive format. The dashboard stays available, with a lightweight check in front of it.

The same instructions can curb consumption in two other ways. Reference your wiki, best-practices docs or usage guidelines, and Claude will surface them when they're relevant. You can also state which model is your default and which workflows call for a different one, which complements user education.